A ticketing company is porting its event parser from TypeScript to Java. The TypeScript version ran without complaint about its schema, yet the Java version refuses one of the schema's constraints on the developer's own machine.

The difference comes from how each Claude SDK prepares schemas for structured outputs, the feature that makes Claude's response follow a JSON schema. The TypeScript helper `zodOutputFormat()` transforms the schema, and the C#, Go (struct schemas, in beta) and PHP helpers transform theirs too. The Java SDK does not. When a class is passed to `outputConfig()`, as in `.outputConfig(Event.class)`, it derives a JSON schema from the class and validates that schema locally, rejecting any constraint that the API does not support.

For the port, the developer has to remove the unsupported constraint from the Java schema class, since the Java SDK will not rewrite the schema to fit.